Unique fonts, cohesive colors and themes, and animations for effects and micro-interactions can be requested in a few lines. The same lines can forbid predictable layouts and component patterns, cookie-cutter design lacking context-specific character, cliched color schemes (purple gradients on white or dark backgrounds in particular), and overused font families, namely Inter, Roboto, Arial, and system fonts. For Claude Opus 4.8, those instructions form the brief `<frontend_aesthetics>` prompt snippet. It works well combined with a concrete design spec or with a request that the model propose options before building.